The `rule_id` value on a Claude Tag rule event tells you which earlier Activity Feed event to compare against. `ccr_agent_proxy_rule_created` and `ccr_agent_proxy_rule_updated` show a domain entry after the change, so the previous event with an identical `rule_id` supplies the baseline, and the differences between the two are what changed. Edits to the text of a path pattern or path prefix don't appear among those differences. The Claude Tag API is a beta available only to Claude Enterprise organizations.